Developers at Jonah's media company complain that Claude Code logs them out like clockwork with `Cloud gateway session expired`. Jonah notices that the interval matches `session.ttl_hours` and opens the Claude apps gateway log:

```text
refresh failed request_id=<id>: invalid_token (…) (at userinfo_no_id_token, …)
```

The line describes a chain of events. The identity provider (IdP) accepted the refresh token but returned no id_token with it. The gateway then asked the IdP's userinfo endpoint for the user's claims, and the IdP rejected the refreshed access token there. The gateway answers `temporarily_unavailable`, so Claude Code keeps its refresh token but can't renew the session.

Gateways before v2.1.260 log the same line without the `(at …)` detail. On v2.1.260 or later, `oidc.scope_on_refresh: true` addresses IdPs such as Okta that return an id_token on refresh only when asked.